The pricing basis of a Claude cost-reduction search is the set of accounting choices used to turn token usage into cost: which price sheet applies, whether the figure is cache-adjusted, and whether promo or standard prices are used. It is locked and stated up front. The reported cost of one and the same run can diverge severalfold across bases, because cache-adjusted accounting, which prices cached input at its lower rate, separates quickly from flat accounting when cache rates are high.